Treating every inbound demand letter the same way is the failure mode that one skill in Anthropic's claude-for-legal repository is built to avoid. In that skill's view, such letters are routine work for in-house litigators: a structured response or a holding letter is enough for most of them, while a small fraction call for escalation. Telling the two groups apart takes triage, a check against existing matters, and a set of options, which is the purpose of the litigation-legal plugin's demand-received skill.